Zero data retention for Claude Code, HIPAA, and customer-managed keys are the three conditions under which a Claude Enterprise organization remains on its current setup. According to Anthropic, an organization with any one of them keeps what it has rather than moving to the single chat and Cowork experience known as Unified Claude.